"Keep your personal account separate" is a checkbox in the Claude team-creation flow that preserves a personal account alongside a new Team plan. It must be checked before the upgrade is completed. With it checked, a new workspace is set up for the team and the individual subscription stays active. Existing chats, projects and personal data remain in the personal account and do not move into the Team organization.